# Five minutes or one hour: picking a prompt cache lifetime

On the Claude Messages API, prompt caching offers two lifetimes (TTLs) for a cached prompt prefix. They differ in write price and in how long an idle entry lasts.

| | Standard | Extended |
|---|---|---|
| Minimum lifetime | 5 minutes (default) | 1 hour |
| Cache write price | 25 percent above base input | 2x base input |

Writing 100,000 tokens therefore costs as much as 125,000 base input tokens with the standard lifetime, or 200,000 with the extended one. Reads are billed at a fraction of the base input price, using a multiplier that depends on the model. Uncached content is regular input, and the `cache_control` breakpoints themselves carry no charge.

**Stay with 5 minutes when** requests sharing the prefix arrive steadily. Each use of the cached content refreshes its lifetime.

**Move to 1 hour when** five minutes is too short. Long responses are one cause. The clock starts when the request that writes or reads the entry begins, not when its response ends. A response that takes 4 minutes to generate leaves 1 minute of a standard lifetime for the next request to start.

**What neither option offers** is manual clearing. A cached prefix goes away only by expiring, after at least 5 minutes of inactivity.

**What the choice means for retention.** The KV (key-value) cache representations and cryptographic hashes of cached content live in memory only and are never stored at rest. After the minimum lifetime of 5 minutes or 1 hour, they are deleted promptly, though not immediately. Automatic and explicit caching are both eligible for zero data retention (ZDR). Anthropic does not store raw prompt or response text unless a model's own data retention requirements apply, or where law or combating misuse requires it.